Rosa supervises a small daycare and uploads the staff's shared hours sheet. Her teachers already subtract lunch when they fill it in, though nothing on the sheet says so. Claude asks her how the sheet handles breaks.

The question comes from the payroll-prep skill in Anthropic's Small Business plugin, which tells Claude to ask which convention an uploaded sheet uses for breaks. A sheet that already nets out lunch, processed as though it doesn't, shortchanges everyone by half an hour a day. According to the skill, this one question prevents the most common upload error there is. Rosa answers that lunch is already deducted, so Claude treats the hours as net of breaks and does not take lunch out a second time.